Planning a close calendar, following how far a close has progressed and spotting blockers are all parts of running a month-end close. The Finance plugin for Claude handles them with a skill that puts tasks in sequence, accounts for their dependencies and tracks their status. That skill is called `close-management`, one of eight included in the plugin.